A freelance web developer wants to add an AI chat to a client's site and dreads setting up a database for message history and a chat framework for streaming. She wonders how little she could get away with.

The road trip planner quickstart (`managed-agents/roadtrip-planner` in the GitHub repository anthropics/claude-quickstarts) shows a small answer. It treats a Claude Managed Agents session, a server-side conversation that Anthropic runs, as a chat backend that is already resumable. Its client has three pieces, all in `src/lib/use-managed-agent-session.ts` and `src/lib/transcript.ts`:

1. One EventSource on `/api/stream`, which proxies the session's live event stream.
2. The SDK's `accumulateManagedAgentsEvent`, run in the browser, which builds the reply from streamed previews.
3. One fold that turns the event array into renderable turns.

No database is needed because the session's event log is the message list.